# `--print-handoff` then `--wait-for-auth` on a remote VM

`--print-handoff` and `--wait-for-auth` combine into the MCP Inspector CLI's typical sequence for OAuth on a remote VM. The sequence assumes a web Inspector is running on the VM with a known `MCP_INSPECTOR_API_TOKEN`, exported with the same value in the shell, or else the web client rejects the handoff link. The first command prints what the human needs to log in through a browser. The second blocks for up to 120 seconds until the token lands, then makes the call.

```bash
mcp-inspector --cli --server-url https://api.example/mcp --print-handoff

mcp-inspector --cli --transport http --server-url https://api.example/mcp \
  --wait-for-auth 120 --method tools/list
```